**Keeping your standards for the next incident**

Once a postmortem task in Claude Cowork has gone well, the approach can be preserved so later runs follow the same practices. There are two options, both requested in conversation: have Claude turn the work done so far into a skill of your own, or give feedback and have Claude edit the existing plugin skill. For postmortems, the skill to edit is the Engineering plugin's `/incident-response`.